Someone who wants to search for B2B prospects and companies in Claude, add work emails and phone numbers to chosen contacts, and save the output as a CSV or JSON file can do so with a plugin in the Claude marketplace called FullEnrich. Users should know that a phone result is not always an office line. According to the FullEnrich listing, personal mobile numbers associated with business professionals can appear among the phone results.